**Q: I just want a quick demo from a CSV of my products. Does the commerce-builder scaffold command have a shorter route than the full interview?**

Yes. `/scaffold-commerce-agent` has a prototype lane that applies when you say prototype or demo. It asks only questions 1, 2, and 10 (the role, the language, and the domain) plus where your data is, and a CSV or JSON export counts as an answer. Everything else takes its default, and the console serves as the shell.

Reading is lighter in this lane too. From the `anthropics/commerce-agents` reference, Claude needs only the role's `backend.py`, `types.py`, `config.py`, and mock, along with `docs/backends.md` and `examples/retail/api/agent_config.py`.